A senior database developer complains that the AI helpers she has used behave like an intern on day one: fluent in general programming, ignorant of her product. A founder of Augment Code has made the same complaint. In Anthropic's case study on Augment, co-founder Scott Dietzen said, “Building an AI that’s a novice with your software isn’t valuable.” He described the company's goal in the next breath: “We wanted to create an AI that becomes an expert in your codebase.” Augment pursues this by combining large language models, including Claude on Google Cloud, with deep knowledge of a customer's own code. The case study presents this as a different approach from current AI coding tools, whose limitations might explain their modest uptake among expert developers.